**Some rows in our Claude Academy report have a null course name. I figured the title was saved at the moment someone signed up, so did the API lose data?**

The title isn't a snapshot from sign-up. In enrollments returned by `GET /v1/organizations/academy/enrollments`, `course_title` gives the course's current title, in English. Anthropic's sample response shows "Claude Code 101". The field turns null when that course is no longer offered to your organization, which explains those rows. The record also has `course_id`, a string with the `acco_` prefix, which you can use to tell courses apart when the title is missing.

As a reminder, the endpoint takes an Admin API key with the `read:academy` scope and serves Claude Enterprise organizations only, excluding Claude Platform (Claude Console) organizations and any with HIPAA readiness enabled.